Checking only the web search limits of a Claude workspace or organization doesn't require sifting through every entry, because both Rate Limits API list endpoints can return a single category. The choices are `web_search`, `model_group`, `batch`, `token_count`, `files`, and `skills`, although the last three come back with no entries in `data`. Pass the chosen category in the optional query parameter named `group_type`.